The destination check in the `nda-review` skill (commercial-legal plugin, Anthropic's claude-for-legal repository) runs before any output is produced. If the user has named a destination, such as a channel, a distribution list, a counterparty or "everyone", Claude is told to ask whether it is inside the privilege circle, meaning the recipients who can get the output without waiving privilege protection. According to the skill, public channels, company-wide lists, counterparty or opposing counsel, vendors, and clients (for work product) waive that protection. The canonical rule is `## Shared guardrails → Destination check` in the plugin's CLAUDE.md.